**Q: Is it either/or? I read that a Claude API tool is called by the model or by sandbox code, never both.**

A tool can have both, because `allowed_callers` is an array that accepts any combination of its values:

```json
"allowed_callers": ["direct", "code_execution_20260120"]
```

`"direct"` lets the model call the tool in a `tool_use` block. `"code_execution_20260120"` lets code running in a `code_execution_20260120` or later sandbox call it, which is known as programmatic tool calling.

Leaving out `"direct"` guides Claude to call the tool only from within code execution:

```json
"allowed_callers": ["code_execution_20260120"]
```

A code execution caller can't be listed on a user-defined tool that has `strict: true`, and the computer use and browser use toolsets accept only `["direct"]`.